**Five mistaken beliefs about Claude's thinking, corrected**

Thinking is the step in which Claude works through a problem before it answers. The beliefs below lead to wrong bills, wrong settings or failed requests on Claude Platform.

**"Reasoning that I never see costs nothing."** All thinking is billed as output tokens, visible or hidden. A Messages API request that sets `display` to `"summarized"` gets a readable summary at the same price as one that leaves it out, so hiding the text saves no money.

**"Switching thinking off is the way to cut cost."** Only a few models accept that. Lower effort is the better first step. Effort governs how readily Claude starts to think and how deep it goes: reduce it when routine requests are slow or expensive, and increase it when answers come back shallow.

**"A managed agent takes the same `thinking` object as a Messages API call."** The agent definition in Claude Managed Agents has no such field. Thinking there is always on, and the adjustment available is effort, set on the agent's model.

**"I should give Claude a fixed number of tokens to think with."** That mode is called extended thinking. It is deprecated and belongs to earlier models. Adaptive thinking, requested with `{"type": "adaptive"}`, lets the amount of thinking follow the difficulty of the request.

**"Thinking combines with any other request field."** Two techniques conflict with it: a forced tool call and a prefill. With either one in the request, thinking is skipped or the API returns an error, so an application that uses them cannot count on getting reasoning first.